# Timeline of a tracking token

A tracking token ties feedback to one search result in the Glean Client REST API. This sequence follows a token through the enterprise-search skill in Anthropic's claude-tag-plugins repository.

**At search time.** Each result from `/rest/api/v1/search` carries its own `trackingToken`, which the caller keeps for later. Backends record impressions at this moment, which is why the impression-only event `SEEN` usually does not need to be sent.

**After a user or agent acts on the result.** The action is reported to `POST /rest/api/v1/feedback` so that the ranker can learn. The request needs both `event`, a string such as `UPVOTE`, `DOWNVOTE`, `CLICK`, `VIEW`, `DISMISS` or `SEEN`, and `trackingTokens`, an array of the saved per-result tokens. The skill's example sends an upvote:

```bash
curl -sS "${GLEAN_BASE_URL}/rest/api/v1/feedback" \
  -H "Authorization: Bearer ${GLEAN_API_TOKEN}" \
  -H "Content-Type: application/json" \
  -d '{"event": "UPVOTE", "trackingTokens": ["token-from-search-result"]}' \
  -w '%{http_code}\n' -o /dev/null
```

**When the response arrives.** The last line of the command discards the body and prints only the status code. That is enough, because any 2xx status means the feedback was recorded. The body itself varies: real Glean answers `200` with nothing in it, and Glean-compatible backends answer `{"status": "ok", "recorded": N}`.

**If the request was malformed.** The skill's API reference assigns `400` to malformed requests, with a missing required field as one example. On real Glean the accompanying body is usually empty or unstructured, while compatible backends may supply `{"detail": "..."}`.